Status `404` from the inclusion proof endpoint of an existing Access Transparency transparency log (`GET /v1/compliance/transparency_log/inclusion`, beta) says the supplied position lies outside the latest published checkpoint, the log's signed commitment to its entries. If you read the index off a served event, the condition is transient, so wait briefly and retry. Any other uncovered position, such as an index the Activity Feed never served, gets the identical status with no promise of ever being covered. The response does not reveal which case applies.